**`POST /v1/messages/count_tokens`**

`POST /v1/messages/count_tokens` is an endpoint of the Claude Messages API, listed in Anthropic's reference under the title "Count tokens in a Message". Its job is to count the number of tokens in a Message. It is separate from `POST /v1/messages`, the endpoint where the model generates the next message in a conversation, although both use the POST method.

```
POST /v1/messages/count_tokens
```